Phase 1, Preparation, opens the complete workflow (Skill 9) of the scientific-problem-selection skill in Anthropic's Bio-Research plugin. Before starting, the user gathers three kinds of context. Background covers research field, current position (grad student, postdoc, PI and so on), lab expertise and resources, and timeline constraints. Starting point asks whether there is a vague interest, a specific problem, existing work that must be built on, or a completely fresh start. Goals include a publication target, a degree requirement, a funding application, a startup foundation or career development.